`test-fixtures/corpus/threads/INC-2036.md` is a file in Anthropic's oncall-kit repository on GitHub. It is a test fixture, and its heading marks it as made up:

```
# INC-2036 — 2026-05-24 (FICTIONAL — test fixture)
```

The file holds an invented incident thread. An alerts bot reports that `deploy-error-rate` is firing, and an on-call engineer named Priya Shah picks it up. She lists her investigation steps, gives the root cause as "config-only deploy flipped feature flag default", records the fix as a config revert, and resolves the incident once metrics are back to baseline.